**Limiting the age of transcripts from Claude Desktop's Code tab**

Sessions run in the Code tab of Claude Desktop leave transcripts, the saved records of those conversations. Claude Code offers a dedicated control for capping how old these particular transcripts can get. It can be defined in two places, user settings or managed settings, and its name is `desktopSessionCleanupPeriodDays`.